**`handshake failure` in a Claude Code cloud session**

`handshake failure`, reported by a preinstalled tool such as `curl` in an Anthropic-hosted Claude Code cloud session, can point to a problem on the remote side. The server that the tool connects to might offer only outdated encryption. To resolve the error, ask whoever runs that server to check its encryption and update it.